Per-model `system` or `tools` in a multi-model Claude conversation are handled by keeping each model's last version, if the conversation is already set up that way. The arrangement still fails in one place: where a model runs the preserved-thinking prefix check, which verifies that the history before a `thinking` block is unchanged, on blocks that another model produced. On that model's requests, set `prefix_mismatch_behavior` to `"drop_block"`. The setting needs `adaptive` thinking.